# Briefing: Questions About the Cortex AppSec (Palo Alto Networks) Plugin

**When do the plugin's components run?**

Two of the components in Cortex AppSec (Palo Alto Networks), a Claude Code plugin, are labeled by their timing. The one named PreToolUse comes ahead of a tool call, meaning one use of a tool, and the one named PostToolUse comes after it.

**Does any part of it send data elsewhere?**

Yes. The marketplace listing flags the component named Cortex Appsec as one that sends data to another service.

| Component | Label on the marketplace listing |
|---|---|
| Cortex Appsec | Sends data to another service |
| PostToolUse | Runs after a tool call |
| PreToolUse | Runs before a tool call |

**What is the plugin meant to do?**

According to its listing, the plugin shifts security left in Claude Code, a phrase that means bringing security work into an earlier stage of development. The listing names two means of doing so. One is real-time SAST guardrails, where SAST is short for static application security testing, which examines code without executing it. The other is supply chain package risk enrichment. The listing describes these as "powered by Cortex AppSec."

**Where is it listed?**

The plugin is in the Claude plugin marketplace, at https://claude.com/marketplace/plugins/cortex-appsec-palo-alto-networks, under the title Cortex AppSec (Palo Alto Networks). That page carries an "Add to Claude" link along with the list of the three included components shown in the table above.